**Q: My working tree has a finished fix plus some scratch files and a half-done commit. Does `/ship` in Claude Code only pick up what I've staged?**

Don't count on that. `/ship` can commit all of your uncommitted changes, including new files, and push your unpushed commits. Clean up before typing it. In your shell, list what has changed and stash each file that should stay out of the pull request:

```bash
git status
git stash push -u -- <file>
```

Repeat the stash command once per file. Move the half-done commit, and any others that aren't ready, to another branch.

Leave the files stashed during the watch, the period when Claude keeps checking the pull request and pushing fixes. After it ends, this brings each one back:

```bash
git stash pop
```